**Decision guide: which Claude Sonnet 5.6 migration steps depend on your current model?**

Some changes for Messages API code moving to `claude-sonnet-5-6` depend on the features you use, and others on the model you are leaving.

**Decide by feature, from any model**

- Structured outputs or strict tools call for two changes: handle output that fails your schema, and take nonstandard keywords out of the schemas.
- An earlier version of the computer use tool should give way to the computer use toolset.
- An MCP server that the API rejects must be renamed.

**Decide by starting model**

The table covers a selection of model-specific steps, not the entire migration.

| Step | Sonnet 4.6 | Sonnet 4.5 | Sonnet 4 | Haiku 4.5 |
| --- | --- | --- | --- | --- |
| Remove sampling parameters such as `temperature` | Yes | Yes | Yes | Yes |
| Replace assistant prefills | No | Yes | Yes | Yes |
| Replace `output_format` | No | Yes | No | Yes |
| Update text editor and code execution tools | No | No | Yes | No |
| Handle the context window stop reason | No | No | Yes | No |
| Replace regional endpoints on Claude Models on Google Cloud (Google managed) | Yes | Yes | Yes | Yes |
| Plan capacity without Priority Tier, if you have a commitment | Yes | Yes | Yes | Yes |

None of these seven rows is on the checklist for Claude Sonnet 5.5, Sonnet 5, or Haiku 5.5. Sonnet 5.5 has a step of its own: heavy traffic on the Claude API should move gradually. Code on a Sonnet model older than Sonnet 4, such as Claude Sonnet 3.7, follows the Sonnet 4 steps.